**Q: Pipeline for the Claude for Healthcare fraud-detection skill? Stages, in order.**

There are three stages, and they start from `corpus.duckdb`, the database file that holds the loaded claims.

1. **Detect** runs deterministic detectors over the claims.
2. **Adjudicate** applies an LLM judge to findings one at a time, on the gray-area detectors.
3. **Synthesize** writes provider narratives and surfaces novel leads.

At the end of the pipeline, the skill in Anthropic's anthropics/healthcare repository produces a dashboard, referral packets and xlsx files. All of these are indicators for human investigation rather than a determination of fraud.